**Each round I send "Tokens left: 41,200" as a one-turn system note. Should I refresh the old notes with the current figure, or flip them to `"never"`, when I resend history?**

Do neither. Resend each old note exactly as first written and put the new figure in a new message. In the Claude Messages API, a turn-scoped system message (`clear_at: "next_user_message"`, beta header `mid-conversation-system-clear-at-2026-08-21`) is cleared once a later user message exists. From then on it costs no input tokens, in the response's usage or in a token count, but it stays part of the history.

On models with preserved thinking, dropping it, changing when it clears, or rebuilding it with a fresh count or timestamp makes every later thinking block fail the prefix check, and the request can get a 400 error.